A bakery owner tried two online coupons for a week. Only about a dozen people redeemed each, and she asks whether that is enough to pick a winner. The sample size guidance in the statistical-analysis skill, part of Anthropic's Data Analyst plugin, suggests caution. Small samples produce unreliable results, even when the p-value looks significant. For proportions such as redemption rates, the skill's rule of thumb is at least 30 events per group for basic reliability, and her dozen redemptions per coupon fall short. Detecting a small effect, such as a 1% change in conversion rate, may need thousands of observations per group. When a sample is small, the skill tells Claude to say so, and it offers this wording: "With only 200 observations per group, we have limited power to detect effects smaller than X%".